**Q: I set my Entra app's identifier URI to `api://<APP_ID>`, so I put that same string in the `audience` field of my Anthropic federation rule. Correct?**

Not for v2.0 tokens. A federation rule matches the claims of the token your workload presents during Workload Identity Federation with the Claude API, and its `audience` field must always equal the token's `aud` value exactly. In a v2.0 token from Microsoft Entra ID, `aud` is the client ID of the audience app registration, which is the bare `<APP_ID>` GUID:

```json
"aud": "<APP_ID>"
```

Enter that GUID without the `api://` prefix. To confirm, decode a sample token and copy its `aud`. Also check `ver`, since v1.0 tokens have different claim names and values.